**I assumed StubHub's Claude assistant only answers in English during business hours and passes real problems to staff. True?**

No. Anthropic's case study says StubHub's Claude-powered AI virtual assistant supports customers in any language, around the clock. It also handles an increasing share of customer issues end-to-end, meaning from the first inquiry through to resolution. The tasks named include tracking orders, retrieving event information, assisting with ticket access and resolving policy questions. Human agents remain part of StubHub's support, since the case study describes Claude as working alongside them.